**I heard Claude Code's security review action found a remote code execution bug at Anthropic, but only after the code was already live. Is that how it went?**

The finding is real according to Anthropic, but the timing was earlier: the bug was fixed before the pull request was ever merged. Anthropic reported that, in the week before its August 6, 2025 announcement, its team built a new feature for an internal tool. The feature relied on starting a local HTTP server meant to accept local connections. The Claude Code security review GitHub action identified a remote code execution vulnerability in it that was exploitable through DNS rebinding.